**Q: Our leadership worries that shipping faster will wreck quality. Did that happen at Spotify, and did they have to do anything to prevent it?**

Spotify reported that quality held, but only with deliberate investment. Niklas Gustavsson, Spotify's Chief Architect and VP of Engineering, told Anthropic's Boris Cherny in an Office Hours interview that Spotify was keeping its quality metrics neutral while significantly improving its speed. He then warned, "But that does not come for free." Spotify had needed to invest in test automation, and he expected the company would have to keep investing in its reliability practices, some of which were changing in the transition. Gustavsson also said there is a real risk of slipping on quality for teams that are not very actively investing in it.